An MCP client may receive a `WWW-Authenticate` challenge whose scopes differ from the ones the server lists in its Protected Resource Metadata: fewer, more, or a different collection altogether. An exact match is also allowed. The 2026-07-28 Model Context Protocol specification permits all of these cases for HTTP authorization, so client code that expects the challenge to fit inside the advertised list breaks a rule. Clients MUST NOT presume any specific set relationship between the challenged scope set and the metadata field `scopes_supported`.